"The Capability Curve" was a session listed for Code with Claude, an event run by Anthropic. Its description opened with a claim about the pace of AI progress: "Frontier models are getting more capable, fast." From that premise, the listing named two topics for the session. The first was where the capability curve is going, and the second was what that direction means for developers building on Claude.